**Before I scope out an integration, how big is the Zoom Revenue Accelerator API, and where are most of the endpoints?**

By the count in the Zoom plugin's reference file, the Zoom Revenue Accelerator API has 75 endpoint operations spread over 51 path templates and grouped under 6 tags. A tag is a named group of related operations. Conversations is the largest with 34 operations, followed by Teams with 18, CRM with 12 and Deals with 8. Accounts has 2 operations, and ScheduleMeetings has just 1. Operations outnumber path templates because one path can accept several HTTP methods, as `/zra/conversations` does with GET and POST. The totals include deprecated operations: of the 2 under Accounts, one is the deprecated GET `/iq/settings/indicators`.